The HealthEx connector, which connects Claude to a user's personal health records, is available to Claude Pro, Max, and Ultra users in the United States at no additional charge. HealthEx itself is currently free. It is a Patient-First Privacy platform that follows the HIPAA Privacy Rule and is SOC2 compliant. Records are retrieved only after the user completes identity verification and gives consent.